**Q: Quick check: in `/customer-research`, an integration partner's docs rank alongside web search results?**

Yes. Both are in Tier 4, external sources, the fourth of five tiers that the customer-research skill in Anthropic's customer-support plugin tells Claude to search. That tier has three parts. Web search covers official documentation, blog posts and community forums. A second part consists of public knowledge bases, help centers and release notes. The last is third-party documentation, which comes from integration partners or complementary tools. Tier 4 sits below official internal sources, organizational context and team communications, and above inferred or analogical sources. The skill rates its confidence Low-Medium, noting that such material "May not reflect your specific situation."